**Questions and answers about MCP working groups**

*Which Model Context Protocol (MCP) working groups are active?*
There are fifteen: Apps, Core Primitives, File Uploads, Filesystems, Governance, Infrastructure, Inspector V2, Interceptors, Progressive Disclosure, Registry, SDK, Server Card, Skills Over MCP, Tasks and Events, and Transports.

*What is the Discord channel `#mcp-apps-wg` for?*
It belongs to the Apps working group, whose focus is the official extension for interactive user interfaces over MCP. The channel name carries an `mcp-` prefix. The three leads are Ido Salomon, Liad Yosef, and Olivier Chafik.

*Who works on native file pickers in MCP hosts?*
The File Uploads working group does, with Den Delimarsky as lead. It addresses how file inputs are declared for tools and elicitation, so that a host can offer a native file picker. Its channel is `#file-uploads-wg`.

*Which group does Sarah Novotny lead?*
Novotny leads the Governance working group, which uses `#governance-wg`. It refines and documents MCP governance processes and community values, and it acts as their steward.

*Is any group looking at alternatives to flat lists of primitives?*
Yes. Tapan Chugh and Sam Morrow lead the Progressive Disclosure working group, found on Discord at `#progressive-disclosure-wg`. Its work is exploratory: it studies how MCP primitives might be organized beyond flat lists.

*Does every group have several leads?*
No. File Uploads and Governance each have a single lead, while Progressive Disclosure has two and Apps has three.